**Reviewing a pull request that contains a Slack automation secret**

A reviewer spots a credential hard-coded in a script that sets up Slack channels for Claude. The commit shouldn't be merged that way, and the value shouldn't be forwarded to teammates either. Such a credential belongs to the whole organization and continues to work even once the person who made it is gone. It is an Enterprise Admin API key, used with the beta Claude Tag API by Claude Enterprise organizations, and it stays unshared and out of source control.